`traces.content_mode` on `anthropic_beta_telemetry_destination`, the Anthropic Terraform provider's OpenTelemetry destination resource, sets what the exported spans contain. Its available values are `"metadata_only"` and `"content"`. The value `content` adds model prompts, responses, and tool inputs and outputs. On create the default is `metadata_only`, and on update `null` sets `metadata_only`; removing the argument from the Terraform configuration, however, keeps the current value.

```terraform
traces = { content_mode = "metadata_only" }
```